**Q: Where did shared helpers live in the toml TypeScript port, and what happened to Decimal and numpy support?**

Amendment A2 to the run1-toml rulebook (toml 0.10.2, anthropics/code-migration-kit-with-claude-code) settled both. Type-keyed dispatch dicts become a `Map` keyed by `_py_type` tags ('str','bool','int','float','list') plus constructor refs for classes, with `_py_type` in tz.ts. `_repr`, which emulates Python's `%r`, is also a shared tz.ts helper that fan-out files import and never re-derive. `isTable()` is exported from decoder.ts and is true when `Object.getPrototypeOf(v)` is `Object.prototype` or `null`. Decimal is dropped because the number path covers it, while the numpy and pathlib encoder subclasses stay as no-op shims under their original names.